**Getting Claude to design with a team's own components**

Someone who wants designs made from their own components can supply them from three kinds of places: a GitHub repo, design files, or raw uploads. More than one design system can be brought in. Claude then uses those components in what it builds, compares its work with the design system, and fixes what needs correcting before showing anything. This is how Claude Design behaves with the design system import that Anthropic rebuilt for greater flexibility and precision.